**Two QuickBooks Payroll cautions in payroll-prep**

The payroll-prep skill in Anthropic's small-business plugin gives two warnings specific to QuickBooks Payroll data. First, employment status is separate from the active flag, so a person marked active can still be not-on-payroll or on paid leave, and both fields must be read before anyone goes into the run. Second, one employee can hold a dozen or more pay rates, most sitting at zero hours, so totals should use the rate that has hours against it rather than the first rate listed.